**Watching a tool's arguments appear as Claude writes them**

*Claude fills in a long `contents` argument and I'd like to see it arrive bit by bit. Is there a switch in the Python SDK?*

The Claude API feature is eager input streaming, which streams a tool's input while it is being generated. The switch depends on how you declare tools. For the beta tool runner, pass it to the decorator:

```python
@beta_tool(eager_input_streaming=True)
def write_file(path: str, contents: str) -> str:
    ...
```

In a manual streaming loop, add `"eager_input_streaming": True` to each user-defined tool definition, next to `"name"`, `"description"` and `"input_schema"`.

One warning applies: with eager streaming the server no longer validates the input, so check the parsed arguments on your side before acting on them.